A support team lead named Kofi changed a setting for the whole Slack workspace and now wonders whether his escalations channel picks it up. He also wants to know whether the chat agent should be able to change things or only look at them.

Both questions are ones the `config-guide` skill, in the `claude-tag-troubleshoot` plugin from `anthropics/claude-tag-plugins`, is meant for. Its `when_to_use` field lists the situations that call for it: a user asks how to set up @Claude (the agent that answers when tagged in chat), how agent scopes, agents or profiles work, how configuration inherits across workspace and channels, how to add a GitHub repo or connection, or what the best practice is for read versus write access.

Kofi's first question matches the inheritance case, and his second matches the read-versus-write case.